**Design note: what to settle before each costly action**

Three actions available to an administrator handling a risk detection flag in Claude Managed Agents have lasting effects. This note pairs each with a question to answer first.

*Archiving a session: does anyone need its files?* After the agent is fixed, its existing sessions still have their original tools. The procedure is to interrupt the sessions that are running, then decide for each of the agent's sessions whether to update its tools or archive it. An archive can't be undone, and the archived session can lose its files. Updating the session's tools is the other option.

*Dismissing a session's flag: is the flag really a mistake?* A mistaken flag is dismissed by opening the menu (⋯) on the session's row and clicking **Dismiss session**. There is no way to take a dismissal back. Archiving and dismissing are therefore the two actions in this process that can't be undone.

*Pausing the agent: must it stop before the fix is in place?* If so, **Pause agent** is on the page with the agent's findings, and it asks you to confirm. The pause can be lifted later by resuming the agent, but one effect persists. Pausing ends the sandboxes of all the agent's sessions, and resuming doesn't bring them back.